The Admin API on Claude Platform on AWS is limited to a fixed set of endpoints. `/v1/organizations/workspaces` supports create, get, list, update, and archive. `/v1/organizations/external_keys` supports register, get, list, update, and delete for customer-managed encryption keys (CMEK), and attaching a key to a workspace validates it. `/v1/organizations/compliance_settings` supports get and update for the Compliance API setting. The telemetry destination endpoints are available, as are the beta Usage and Cost Analytics API endpoints `/v1/organizations/analytics/usage` and `/v1/organizations/analytics/cost`. No other Admin API endpoints are available on this platform.